After his team added an in-network proxy for credentials, Olu, a platform engineer at a media company, saw that the WebSocket each Claude Code task used to open for GitHub work had disappeared from the worker hosts. Pushes to github.com still succeed.

The path changed. In a Claude Code self-hosted environment (public beta, Team and Enterprise plans, off by default), each session runs as a child Claude Code process. With Anthropic-managed git, that child normally opens a WebSocket connection to `api.anthropic.com` carrying github.com traffic from `git` and `gh`.

Olu's runners now use a self-hosted Agent Proxy, a public beta that needs Claude Tag and adds saved credentials to sessions' requests. Behind it, the Agent Proxy relays GitHub traffic to Anthropic in place of the child's WebSocket connection. Anthropic receives that relayed GitHub traffic, and what it receives can include secrets that sessions send.